Users of a travel itinerary app sometimes see the assistant's reply begin partway through. The Go backend posts the traveler's question first and connects for live output afterward, and the developer has been hunting for a rendering bug.

The order of calls is the thing to fix. In Claude Managed Agents (beta), a session's event stream uses server-sent events (SSE) and delivers only events that occur after the stream opens. Anything emitted between sending and connecting is not delivered on it. The stream-first pattern opens the stream before the user message goes out, shown here in the Go SDK:

```go
stream := client.Beta.Sessions.Events.StreamEvents(ctx, session.ID, anthropic.BetaSessionEventStreamParams{})
defer stream.Close()

if _, err := client.Beta.Sessions.Events.Send(ctx, session.ID, anthropic.BetaSessionEventSendParams{
    Events: []anthropic.BetaManagedAgentsEventParamsUnion{{
        OfUserMessage: &anthropic.BetaManagedAgentsUserMessageEventParams{
            Content: []anthropic.BetaManagedAgentsUserMessageEventParamsContentUnion{{
                OfText: &anthropic.BetaManagedAgentsTextBlockParam{Text: "Plan two days in Lisbon"},
            }},
        },
    }},
}); err != nil {
    panic(err)
}
```

After sending, the backend loops with `stream.Next()` and reads each event from `stream.Current()`.